**Q: I'm building a trace viewer for Managed Agents. What child spans can hang off a turn?**

An `anthropic.session.turn` span, which the Claude API emits over OpenTelemetry for the agent's work on a session thread for one trigger, can have these children:

- `anthropic.model_request` spans.
- An `anthropic.compaction` span for each compaction that completes in the turn.
- A tool span, such as `anthropic.tool_use bash`, each time the API runs a tool in the turn, with some exceptions.
- MCP client spans, except those for tool calls.
- An `anthropic.session.turn` span for each turn on another thread that this turn or its reply starts.
- An `anthropic.session.outcome_evaluation` span for each iteration of an outcome evaluation that this turn starts.

Turn spans can therefore nest inside one another.